**Permission mode in a Code Mode session**

The permission mode controls two things in Code Mode, Claude Code's experimental, off-by-default feature in which Claude writes JavaScript that makes tool calls. It decides how that code is checked, and it decides whether you can talk to Claude while the code runs. In auto mode and `bypassPermissions` mode, a piece of code can run from start to finish with no permission prompt. That isn't true of every call: some still prompt you, such as the actions that no mode auto-approves.